**Replies that appear one token at a time in CopilotKit**

In the personal finance sample for Claude Managed Agents, which is in beta, the assistant's answer fills the CopilotKit chat token by token instead of arriving whole. Each thread in that chat is also backed by a managed session running the agent loop server-side. A single component accounts for both the streaming and the thread-to-session mapping: the AG-UI adapter for Claude Managed Agents.